For a quarterly review, an engineering director wants contribution numbers for her teams' use of Claude Code. A colleague at another company mentioned getting them from Claude Code analytics, yet she can't get them for her own organization and suspects that an administrator skipped a setup step.

No step was skipped. Her organization has zero data retention (ZDR) enabled for Claude Code, and contribution metrics in Claude Code analytics aren't available to ZDR organizations. The reason is the same one that stops such organizations from linking the Claude GitHub App: Anthropic would have to store the organization's GitHub connection, which ZDR doesn't allow. She should plan the review without those metrics. If her organization concludes that it needs GitHub linking, it can contact its Anthropic account team to talk through the ZDR configuration.